**Q: We attached a bundle to a channel months ago and only now shared that channel with another company. I assume the old bundle stops working once it's shared?**

No, it keeps applying. In a Slack Connect channel (one shared with another company) where Claude Tag answers, a bundle attached directly to the channel applies whether it was attached before or after the channel was shared, and regardless of who attached it. The exception is a bundle set to apply only in channels with guests.

This matters because a bundle carries connectors and repositories, and Claude can use them for anyone it answers in the channel, including the other company's people. If you don't want that, open the channel's page under **Claude's access > Channels** and remove the channel from the bundle.